**Q: Our app serves dozens of Zoom accounts and their access tokens keep going stale between calls. What's a sensible way to deal with that?**

The partner-built Zoom plugin for Claude (`anthropics/knowledge-work-plugins`) shows a helper, `getValidToken(accountId)`, in its Marketplace Publishing & ISV Guide. It loads the customer's row from the `zoom_installations` table and throws "Account not installed" if none exists. Then it checks the stored expiry:

```javascript
if (new Date(installation.token_expires_at) < new Date()) {
  const newTokens = await refreshTokens(installation.refresh_token);
  // ...
}
```

When `token_expires_at` is in the past, the helper refreshes using the stored refresh token. It saves the new access token, the new refresh token and the new expiry to the row before returning the new access token. A token that has not expired is returned as stored.